**How can I see what's currently attached to a Claude Managed Agents session?**

List the session's resources, the items such as mounted files that have been added to it. The HTTP endpoint is `GET /v1/sessions/{session_id}/resources`, and the CLI equivalent is `ant beta:sessions:resources list`. With the Python SDK:

```python
listed = client.beta.sessions.resources.list(session.id)
for entry in listed.data:
    print(entry.id, entry.type)
```

Each entry in `data` has an `id` and a `type`. The `id` is the resource ID, the value you need when removing a file from the session, so listing is a way to recover it if you didn't save it. Claude Managed Agents is in beta under the header `managed-agents-2026-04-01`.